**In an example I saw a weather function handed to Claude as a tool with no schema anywhere. Where does the tool's description come from?**

It comes from the function itself. The `@beta_tool` decorator in the Anthropic Python SDK generates the tool schema from the function's signature and docstring, so a pure Python function can act as a tool (tool use is also called function calling):

```python
import json
from anthropic import Anthropic, beta_tool

@beta_tool
def get_weather(location: str) -> str:
    """Get the weather for a given location.

    Args:
        location: The city and state, for example, San Francisco, CA
    Returns:
        A JSON-encoded string with the location, temperature, and weather condition.
    """
    return json.dumps(
        {"location": location, "temperature": "68°F", "condition": "Sunny"}
    )
```

Here the docstring has `Args:` and `Returns:` sections, and the body returns a JSON string.